# An administrator's notebook: surveying our plugin marketplaces

These notes come from taking over plugin administration for a Claude Enterprise organization, using the Plugins API through the Python SDK with an Enterprise Admin API key.

**Monday.** `GET /v1/organizations/plugin_marketplaces` returned more rows than expected. It includes members' personal marketplaces next to the organization's, with the most recent `created_at` on top. Filtering on `owner_type` (`organization` or `user`) or on `source` trims it, and `limit` accepts 1 to 1,000.

```python
import anthropic

client = anthropic.Anthropic()

marketplaces = client.organization.plugin_marketplaces.list(owner_type="organization")
for marketplace in marketplaces:
    print(marketplace.id, marketplace.name)
```

The loop pulls more pages automatically.

**Tuesday.** An empty marketplace was in the list, which gave me the ID I need to upload into it or to filter plugins by it. `client.organization.plugin_marketplaces.retrieve("marketplace_01Lp8uM5qS1yG6tV3aW4kQ7r")` fetched it alone, through `GET /v1/organizations/plugin_marketplaces/{marketplace_id}`. The library marketplace was not listed. It shows up once something has first been created in it, in claude.ai or by API.

**Wednesday.** One marketplace showed `default_installation_preference` as `not_available`. That field is the organization-wide installation value its plugins inherit. I wrote `not_available` to it, expecting nothing to happen, and a `marketplace_updated` event appeared. The default had never been set, so the marketplace held no setting and my first write counted as a change. A second identical write changed nothing. The step is permanent in one respect: the default can never be `null` again, here or in claude.ai.

**Thursday.** I set defaults on a `manual` marketplace and a synchronized one. Both worked and returned the marketplace. Each change produced a single event, with none per plugin, and every plugin kept its `updated_at`. The same call on a member's personal marketplace returned `403`.